**Q: A line was supposed to reuse a prior part's model, but the model wasn't there and Claude built from the drawing. Why does the report say C2 instead of B?**

Because the `rfq-to-quote` skill in Claude for Manufacturing instructs Claude to name the geometry path that actually ran. Path B means adapting a different prior part's model, and path C2 means building from the drawing in a new document. When a path B line gets built from the drawing because the prior model was not there, it is reported as C2 along with the reason, never as path B. Labeling it B would tell the estimator that a prior part's proven geometry was reused when it was not.